Cognitive Services User is the Azure data-plane role for direct model inference, and it is the specific role that users need on the Foundry resource for the Claude Office add-in's keyless Foundry path. The claude-for-msft-365-install plugin rules out two similarly named roles. Cognitive Services OpenAI User covers OpenAI models only. Foundry User / Azure AI User is the renamed role for the Foundry agent and project plane, which is a different data plane.